**Q: I set `scheduledTasksEnabled` to `false`, but one user's SSH remote session in Claude Desktop can still schedule `/loop` work. Why didn't the setting take?**

The setting applies when the Claude Code engine on the SSH host starts. An engine that starts while `scheduledTasksEnabled` is `false` has none of Claude Code's scheduling tools, so `/loop` can't schedule work in it. An engine that was already running when you made the change keeps those tools until Claude Desktop replaces it, which is probably what you're seeing.

Be aware that the setting doesn't stop all unattended activity. Even in an engine without scheduling tools, other events, such as the end of a background command, can still start a turn (a stretch of Claude's work until it finishes responding).